**New to this. I listed `./src/*` under `denyWrite` in Claude Code's sandbox settings on Linux, and commands still change files in `src`. What did I get wrong?**

The `*` is being read as a literal name. On Linux and WSL2, the write lists under `sandbox.filesystem` (`allowWrite`, `denyWrite`, and `ask` entries for writes) support a single wildcard form, a trailing `/**`. An entry like `./src/*` therefore matches only a file or directory inside `src` that is actually called `*`, and it matches nothing if there isn't one.

Name the directory itself, which covers everything beneath it. In the project's `.claude/settings.json`:

```json
{
  "sandbox": {
    "filesystem": {
      "denyWrite": ["./src"]
    }
  }
}
```

If you want only some paths covered, give each its own entry.